**When "allow" arrives from somewhere else**

An agent's script can confirm its own call if it has a Developer API key or a Claude API access token, which is why the agent shouldn't be given one. The Python reference client for Claude Managed Agents async tools adds a local check. Any confirmation echo removes the custom tool call from the waiting dictionary `asked`, whatever its result. After an `"allow"` that this client never granted, the tool stays unexecuted and the agent gets an error result containing "this client didn't approve the call". The deciding record is the `approved` set.

```python
call = asked.pop(event.tool_use_id, None)
# in the worker
if call.evaluated_permission == "ask" and call.id not in approved:
    raise PermissionError("this client didn't approve the call")
```